**Q: I registered a `PreToolUse` hook to check file writes, and it's getting called for everything the agent does with tools. Did I break something?**

Most likely you left out the `matcher` pattern. In the Claude Agent SDK, a hook entry with no matcher runs its callbacks for every occurrence of the event, which for `PreToolUse` means every tool call request. The recommended practice is to target specific tools with a `matcher` whenever possible.

Compare these two TypeScript entries, where `checkWrite` is a callback you define:

```typescript
// Runs on every tool call request
PreToolUse: [{ hooks: [checkWrite] }]

// Runs only for Write and Edit calls
PreToolUse: [{ matcher: "Write|Edit", hooks: [checkWrite] }]
```

The Python form of the second entry is `HookMatcher(matcher="Write|Edit", hooks=[check_write])`.